**Q: I'm bringing up a second Docker Compose host for our MCP tunnel. I assume I repeat everything from the original machine, including setup and the renewal job?**

Only part of it. On a host that you add to an existing Claude Enterprise MCP tunnel, leave two things out: don't run setup, and don't schedule certificate renewal. The added host uses the server certificate and certificate authority of the first host, meaning the one you set up originally.

What you do repeat is the Docker Compose prerequisites. Among them, the new host needs its IP allowlist entry and its outbound connections. After that, you prepare a deployment directory, copy files from the first host, protect the TLS files, store a connect token, and start the stack.